`Unknown named parameter $model` is the error that greets a developer at a garden-supply shop after deploying a plant-care assistant. The same PHP code ran fine on a laptop, but the production server has an older copy of the Anthropic PHP SDK installed.

The call in question streams a Claude reply using named parameters:

```php
$stream = $client->messages->createStream(
    model: 'claude-opus-5-6',
    maxTokens: 64000,
    messages: [['role' => 'user', 'content' => 'How often should I water a fern?']],
);
```

That calling style arrived with v0.5.0 of the SDK. In v0.4.0 and earlier, the arguments went into a single `$params` array, so passing `model:` by name throws the error above. The code itself is correct for current releases, and the remedy is to upgrade the package where the old version is installed:

```
composer require "anthropic-ai/sdk"
```